An agent that reconciles seasonal timetables for a ferry operator stopped one night without delivering a schedule. The client kept its connection open until morning, hoping the agent would try again, and recorded nothing about the cause.

The last event from Claude Managed Agents was `session.status_idle` with `stop_reason.type` set to `retries_exhausted`. That value marks a terminal failure, so staying in the stream loop gains nothing. The client should break and then call `sessions.retrieve()` to read the error state. In TypeScript:

```ts
let reason
for await (const event of stream) {
  if (event.type === 'session.status_terminated') break
  if (event.type === 'session.status_idle' && event.stop_reason.type !== 'requires_action') {
    reason = event.stop_reason.type
    break
  }
}
if (reason === 'retries_exhausted') {
  console.error(await client.beta.sessions.retrieve(session.id))
}
```

Keeping `reason` separates this failure from `end_turn`, which is normal completion and leaves the loop through the same `break`.